**Q: I've run on-call rotations for years and I'm wary of integrations that turn out to be thin. Once an agent is hooked up to Rootly, what can it actually touch? Just incidents?**

It reaches well past incidents. Rootly's listing in the Claude marketplace says that agents using the Rootly MCP server, the component that links AI agents to Rootly's incident management platform, can query and manage eight kinds of data: incidents, alerts, on-call schedules and overrides, teams, services, workflows, retrospectives, and reliability metrics. All of this goes through the Rootly API. Note the two verbs, "query and manage": agents can make changes as well as look things up. For on-call work specifically, both the schedules and their overrides are in scope.